Partway through a long session of organization housekeeping, the admin at a meal-delivery startup sees commands that worked earlier begin failing with 401. He had signed in to `ant`, the Claude API's command-line tool, under an `admin` profile and exported the token to `ANTHROPIC_AUTH_TOKEN`.

That token has a short life, and the copy in the environment variable is never renewed on its own. Recovery takes up to two steps.

First, he repeats the export, which fetches a fresh token when the previous one has expired:

```bash
export ANTHROPIC_AUTH_TOKEN=$(ant auth print-credentials \
  --profile admin --access-token)
```

Should 401 responses continue, he signs in again with exactly the command he used originally. For him that was `ant auth login --profile admin --admin`; someone who used `--scope "org:admin"` repeats that form. Afterwards he runs the export once more.